**Troubleshooting: the Claude Console won't let you delete an encryption key**

**Symptom.** An administrator tidying up customer-managed encryption keys (CMEK) on Claude Platform tries **Delete encryption key** in the Claude Console and can't complete it.

**What that action removes.** Under CMEK there are two separate objects. The key itself sits in your key management service (KMS). Claude has only a record that points to the key. The Console action deletes the record, which is a different act from deleting the key.

**Cause.** The record can be deleted only while no workspace uses the key. Check archived workspaces too, because an archived workspace that uses the key blocks the deletion just as an active one does.

**Fixes that don't work.**

- *Detaching the key from the workspace.* A workspace with CMEK can't return to having no key.
- *Pointing the workspace at another key.* Switching keys isn't possible either.
- *Deleting the key in the KMS as a shortcut.* This is a separate and destructive action. Once you delete the key, schedule it for deletion or destroy its key material, Anthropic can't recover the data it protects. Anthropic keeps no copy of your key, so it has no way to reverse the step.

**If the real goal is to stop using this key.** On Claude Platform, create a new workspace with a different key, or without one, and send your traffic there. Claude Enterprise offers no equivalent: an organization can't change keys or stop using CMEK.

**If no workspace uses the key.** The deletion is then permitted. Confirm that you picked the right record first, since deleting it can't be undone.